**Q: One of my MCP servers asks me for input partway through a task, with a form or sometimes a link to open. Can Claude Code hooks tell me about that?**

They can. These requests are MCP elicitations, and the `Notification` hook event has four types for them, each usable as a matcher:

* `elicitation_dialog`: an MCP server opens an elicitation form, and you haven't typed for about six seconds.
* `elicitation_url_dialog`: a server asks you to open a browser URL, with the same six-second condition.
* `elicitation_complete`: a server reports that a URL-mode elicitation is complete.
* `elicitation_response`: an elicitation response is sent back to the server.

For an alert that your attention is needed, match on the first two.